The chief financial officer of a company in Olu's portfolio has just resigned. Olu, who manages money at a family office, wants to record the news in a way that shows later what it meant for his position.

The thesis-tracker skill from Anthropic's anthropics/financial-services repository (equity-research plugin) keeps an update log, and each entry has five fields. The date says when it happened. The data point says what changed, such as an earnings beat, management departure or competitor move. The thesis impact states whether the news strengthens, weakens or neutralizes a specific pillar, one of the arguments supporting the investment thesis. The action is No change, Increase position, Trim or Exit. The updated conviction is High, Medium or Low.

Olu's entry would log a management departure against a particular pillar. The repository notes that its agents do not execute transactions or make investment recommendations.